**What was Duvo trying to fix?**

According to Marek Paris, Duvo's co-founder and CPTO, the goal was to turn knowledge into execution. In Anthropic's customer case study on the company, he said: "We wanted to close that gap between knowing what should happen and actually making it happen. Across every transaction, every supplier, every system." Duvo builds Claude-based AI agents that run procurement, supply chain and category management processes for retail and consumer packaged goods companies. The case study describes operations teams at those customers who know exactly what needs doing but cover only the top 20 suppliers and the most urgent issues, leaving hundreds of smaller actions untouched.